Someone who wants to watch Claude Code audit a multi-agent system, fold a single subagent and report numbers from before and after the change can practice on a fictional case. The case is a customer support agent for an invented appliance retailer, Tamberwick Home, in which one router sits ahead of six specialist subagents kept in the `app/` folder. The instructions for the exercise are in `RUNBOOK.md`, under `examples/support-desk/` in the anthropics/single-agent-loop-kit repository on GitHub.